Two minutes between archiving and deleting gives the sandbox time to save an agent's memory changes on a self-hosted Claude Managed Agents server. Before archiving, let the session leave the `running` state, because the server can otherwise refuse the archive request, and copy out any `/workspace` files worth keeping, because the volume is removed on archive. Follow this routine for every session that uses a memory store. Changes the sandbox never saved are permanently lost when the session is deleted.